**When wider review applies to an MCP filesystem spec change**

Wider review is the extra step that separates the two routes by which the Filesystems Working Group can change the Model Context Protocol (MCP) specification. Both routes begin with consensus in the group and continue to approval by the Core Maintainers. A change that ends there is one classed as additive. A change that must go through wider review on top of those two steps is one classed as breaking or fundamental.